**Triage table: loud and quiet failures with thinking type `"enabled"`**

Extended thinking is the Claude API mode, selected with thinking type `"enabled"`, in which `budget_tokens` sets a fixed thinking budget. Most mistakes with it produce a 400 error, but one common mistake produces a normal response with no thinking in it.

| What the request did | Result |
| --- | --- |
| Set `budget_tokens` below 1,024 | 400 error |
| Set `budget_tokens` equal to or above `max_tokens`, without interleaving | 400 error |
| Set `budget_tokens` above the model's context window, with interleaving | 400 error |
| Sent `max_tokens: 0` | 400 error |
| Sent `"enabled"` to a model that rejects it | 400 error |
| Began the final assistant turn without a thinking block | Served with thinking off |

Interleaving means thinking between tool calls. In that mode one budget spans every thinking block of an assistant turn, so it may exceed `max_tokens`, and the context window becomes the ceiling.

The `max_tokens: 0` error rules out cache pre-warming for extended thinking requests.

For a model error, check the model name. Claude Mythos Preview, Claude Opus 4.6, Claude Sonnet 4.6, Claude Opus 4.5 and Claude Haiku 4.5 accept `"enabled"`, although it is deprecated on Opus 4.6 and Sonnet 4.6. Claude Sonnet 4.5, Claude Opus 4.1, Claude Opus 4 and Claude Sonnet 4 have extended thinking as their only thinking type, on platforms that still serve them. The other models in Anthropic's list of thinking types by model return the 400 error.

The last row needs the closest look because nothing is rejected. Claude thinks at the start of each assistant turn that isn't prefilled, and the request's final assistant turn must open with a thinking block. A prefilled response, on a model that accepts prefill, is served with thinking off.